Between site visits, a freelance landscape designer has only her phone. She wants to put together a project page for a homeowner, have it appear under her own business's web address, reuse her usual layout, and find out when the homeowner actually looks at it.

The Claude marketplace listing for the Send plugin describes a feature for each of the four wishes. Send publishes HTML created in Claude as a sharable link, and according to the listing it offers direct upload hosting on the user's own domain, custom HTML templates, and the ability to create from mobile. It also says the user gets notified in Gmail when the web site is opened.

For the designer, that means a page made from her phone with a custom template, hosted on her domain, and a Gmail notice when it is viewed.